**Two clients, two workspaces, one Python process**

A program that needs two workspaces on Claude Models on Google Cloud (Anthropic managed) can give each beta SDK client its own values at construction, since those override whatever the environment holds.

```python
from anthropic import AnthropicGoogleCloud

search = AnthropicGoogleCloud(project="orders-app", workspace_id="wrkspc_...")
reports = AnthropicGoogleCloud(project="orders-app", workspace_id="wrkspc_...")
```

Ruby takes the same two names as Python, `project` and `workspace_id`. In TypeScript and PHP the pair is `project` and `workspaceId`. A Rust program starts from `google_cloud::ClientBuilder::from_env()` and calls `.project()` and `.workspace_id()`.